A wildcard placed early in a SPIFFE ID leaves the later segments unchecked, and all workloads sharing the prefix gain Claude API access. You still have to put it there when Idira Secure Workload Access includes a pod or container name before the end of the ID: the `*` in the Workload Identity Federation rule's `subject_prefix` goes at that name's position. What verifies the rest of the ID is a second piece that you add to the rule, a `condition`.